A tutor is writing a small web app that sits in the sidebar of her online Zoom classes. It needs to know which meeting it is in, who is using it and who else has joined.

The zoom-apps-sdk skill, a reference in the partner-built Zoom plugin for Claude (repository anthropics/knowledge-work-plugins), lists four Zoom Apps SDK methods that read this information:

- `getMeetingContext()` returns the meeting ID, topic and status.
- `getUserContext()` returns the user's name, role and participant ID.
- `getRunningContext()` returns the current running context, meaning the Zoom surface where the app is open, such as `inMeeting`.
- `getMeetingParticipants()` lists the participants.

She must name each one in `config()` first, because only listed capabilities are available:

```javascript
await zoomSdk.config({
  capabilities: [
    'getMeetingContext',
    'getUserContext',
    'getRunningContext',
    'getMeetingParticipants'
  ],
  version: '0.16'
});
```

`getMeetingContext`, `getUserContext` and `getMeetingParticipants` also require the `zoomapp:inmeeting` OAuth scope in Zoom Marketplace.